Bulk changes make a mess of the history screen in a furniture manufacturer's admin tool. When an administrator changes several Claude projects at once, events with identical timestamps swap places on every refresh. The developer had been re-sorting events on the timestamp alone, which leaves equal values in no fixed order.

The Activity Feed of the Claude Compliance API, the record of who did what and when in an organization, already arrives in a defined order. Activities come newest first. When two of them have the same `created_at` value, the activity ID breaks the tie.

The simplest repair is to drop the custom sort and display records in the order the feed returns them. A tool that stores activities should keep the activity ID next to `created_at`, since the feed's order depends on both values.